A regulator has opened an inquiry into a utility company, and its in-house lawyer is unsure how to describe it in a log that mostly holds lawsuits. The company isn't suing or being sued, and no court is involved.

The identification step of `/matter-intake`, a skill in the litigation-legal plugin of Anthropic's claude-for-legal repository, has values that fit. It records five things: the matter name as commonly referenced (for example, "Acme v. Us 2026"), the counterparty, the matter type, our role and the jurisdiction. Type and role come from fixed lists:

```
Matter type: contract | employment | ip | regulatory | investigation | product | other
Our role:    plaintiff | defendant | claimant | respondent | investigated
```

Jurisdiction can be a court, an arbitration forum or a regulatory body. The lawyer could pick `regulatory` or `investigation` as the type and `investigated` as the role, and name the regulator as the jurisdiction.